Every time an administrator at a bike-sharing company edits a Claude setting, she logs the change in a ticket. A developer built an internal wiki widget from those tickets, and it sometimes describes a state that staff don't see in practice.

Tickets record what someone configured, which isn't always what applies. The Compliance API's Get effective organization settings endpoint, `GET /v1/compliance/organizations/{org_uuid}/settings`, returns the settings actually in force for one organization under your parent organization. Four things are applied before it answers: regulatory restrictions (such as HIPAA), feature-availability rules, organization-type defaults, and inter-feature dependencies. The result can therefore differ from the administrator's input. For example, `code_execution_network_egress_enabled` is `false` whenever code execution is off.

The widget should call this endpoint for each linked organization, using a Compliance Access Key that has the `read:compliance_org_data` scope, and display what comes back.